**Running an SDK agent in a container or serverless environment**

Developers who plan to put an agent built with the Claude Agent SDK into a container, or to run it on serverless infrastructure, have guidance available for both approaches. Anthropic addresses these service deployments under the title "Hosting the Agent SDK". A related topic for the same scenario is session storage, which persists an agent's sessions to a backend of your own.